A help-desk bot at an insurance brokerage receives requests like "check Jane's Claude access" or "remove this former employee." The brokerage is on Claude Enterprise (claude.ai), and tickets identify people only by email address.

The Admin API member endpoints handle this in two steps. `GET /v1/organizations/users` lists members or looks one up by email, which gives the bot a user ID. With that ID, the path `/v1/organizations/users/{user_id}` does three jobs: `GET` reads the member, `POST` changes the role, and `DELETE` removes the member.

Listing members with the Python SDK, with an Enterprise Admin API key in `ANTHROPIC_API_KEY`:

```python
import anthropic

client = anthropic.Anthropic()
users = client.organization.users.list(limit=20)
for user in users:
    print(f"{user.id}: {user.email} ({user.role})")
```

Reads need the `read:members` scope and writes need `write:members`. Members holding `owner`, `membership_admin` or `primary_owner` cannot be modified or removed through this API.